**Can a saved Claude Code workflow be global, or is it tied to the repo where I saved it?**

It can be global. A dynamic workflow is a `.js` script that the runtime executes to spawn and coordinate many subagents. Save the script in `~/.claude/workflows/` and it is available across all your projects on that machine.

Saved workflows load at startup, provided workflows are turned on, and each one runs as a `/<name>` command. Watch for name collisions: if a project has a workflow with the same name in its `.claude/workflows/` directory, the project workflow takes precedence over your global one.